Ravi teaches high school history and works mostly on a shared school computer where he would rather not install anything, plus his own Android phone. A colleague mentioned a Claude app for computers, and Ravi assumes he would need it to get started.

He doesn't. Anthropic's Claude product overview page answers the question "Do I need the desktop app?" with a plain "No." Claude runs on the web and on mobile, for both iOS and Android. Ravi can use Claude in a browser on the school computer and on his Android phone, and a colleague with an iPhone could use the iOS version. The desktop app exists for people who want Claude to reach the folders and applications on their own computer, and the Download page lists all of the app options if Ravi wants to compare them later.